`static_bearer`, `environment_variable` and `mcp_oauth` vault credentials in Claude Managed Agents (beta) are covered by a 403 from `limited` cloud sandboxes. It applies to creating an `mcp_oauth` or `static_bearer` credential or updating its `auth` with no `refresh` block, and to creating an `environment_variable` credential or updating its `auth`. Creating or updating a vault, and any other credential create or update, such as editing only `display_name` or `metadata`, gets the same 403. For another organization's key the error arrives in stages from December 14, 2026. For the session organization's key it starts at a later date.